**Vocabulary: the state of work in Claude Managed Agents async tools**

Async tools (beta) in Claude Managed Agents let tool calls run while the agent continues. The agent writes *scripts*, short pieces of code that call its tools and wait for results. Several terms describe where that work stands.

**Waits on you.** A call is in this state for as long as it needs something from your side: a confirmation or a result from your application. In a self-hosted sandbox, the party it needs can be your worker.

**Open (a call).** A call stays open until it has a result.

**Open (a script).** A script ceases to be open in one of two ways. Either the server ends it, or its code has completed and none of its calls is open. Completed code alone is not enough: a script whose code has finished but which has one call without a result is still open, unless the server has ended it.

**Stop.** A stop halts the agent. The budget causes one, a refusal causes one, and so do many errors. A stop usually leaves the agent's scripts open, so a halted agent doesn't imply that the scripts it started have ended.

These states are separate from the agent's ordinary waiting. In normal operation the agent waits until a script gives output, a script ends, or a message arrives. It then has three options: respond, start further scripts, or wait again.